Wei Ling supervises a small support team at a logistics firm. Her week involves reading application logs after incidents, keeping track of open cases and building charts for Monday's meeting. She wonders whether one assistant could cover these jobs, or only answer search questions.

The Claude marketplace listing for the Elastic Cloud Serverless plugin names a range of tasks wider than search. According to the listing, a user who connects Claude to an Elastic Cloud Serverless project can run ES|QL queries, explore indices, investigate logs, manage cases, create visualizations and orchestrate workflows, "and more."

Three of those match Wei Ling's week directly: log investigation for incidents, case management for her open items and visualizations for the meeting. These are the listing's own claims about the plugin, and they apply to data held in an Elastic Cloud Serverless project.